Does existing client code have to change when OpenTelemetry is added to a TypeScript project that uses `@anthropic-ai/sdk`? With global registration it can stay as it is. Three registrations are made before the first traced call: `trace.setGlobalTracerProvider`, `context.setGlobalContextManager` and `propagation.setGlobalPropagator`, all reached through `@opentelemetry/api`. Spans are then produced for requests like `client.messages.create(...)` from a client built as plain `new Anthropic()`.

```typescript
trace.setGlobalTracerProvider(provider);
context.setGlobalContextManager(new AsyncLocalStorageContextManager());
propagation.setGlobalPropagator(propagator);

const client = new Anthropic(); // no tracing options
```